**Q: My understanding is that the Basic Docs plugin for Claude fills in a government form and then submits it to the agency for me. Have I got that right?**

A: Only the first half is right. The Claude marketplace listing for Basic Docs says plainly that it hands nothing in. What it describes is a sequence that ends with a PDF in your hands: Claude finds the right form, explains each box in the agency's own words, and fills the form with what you say. It then gives you a link where you check, sign and download the PDF. The listing also states that Basic Docs is not legal advice.